The industry table in the lead-finder skill, part of Anthropic's Small Business plugin, tells Claude where to research look-alike companies in particular sectors. Manufacturing searches go to supplier directories, trade show exhibitor lists, and industry registries. Nonprofit searches go to grantmaker databases, state charity registries, and foundation 990 filings. Property management searches go to property records, apartment association rosters, and listing sites.